**How are the boxes and arrows drawn in a code map made with the Playground plugin?**

They are SVG shapes created in code. The code map template of the playground skill, found in Anthropic's claude-plugins-official repository, calls for an `<svg>` element with dynamically generated nodes and paths. Each node, the box for one component, is a rounded rectangle with a title and a subtitle, and the subtitle shows the component's file path. A node titled API Client might carry the subtitle `src/api/client.ts`. Each connection is a curved bezier path with an arrow marker, and its look depends on the connection's type, so different kinds of relationships can be told apart on the canvas.